Spec sheets for gears and brakes pile up at an online bicycle-parts shop, each uploaded for Claude from Java. The developer holds a list of file IDs and wants a maintenance script that acts on one file at a time.

The Claude Files API has a method for each action, and in the Claude Java SDK each takes the file ID as a `String`. That ID is the value that `id()` returns on a file's `FileMetadata`.

```java
client.files().retrieveMetadata(fileId); // look up a file's metadata
client.files().download(fileId);         // download a file
client.files().delete(fileId);           // remove a file
```

To check on a sheet uploaded earlier, the script calls `retrieveMetadata`. When a part is discontinued, it calls `delete` with that sheet's ID. Downloading a file goes through `download`. These methods are out of beta and need no beta header with SDK 2.56.0 or later.